**We pass userEmail, tk and zak into ZoomMtg.join() every time, even when they're undefined. Harmless, surely?**

It can hurt. The Client View skill in the partner-built Zoom plugin warns that passing undefined for some optional fields can cause runtime join errors in the Zoom Meeting SDK for Web. Its example builds the payload from `signature`, `meetingNumber`, `userName`, `passWord` and the `success` and `error` callbacks, then adds optional fields only when they have real values:

```javascript
const joinPayload = {
  signature: signature,
  meetingNumber: meetingNumber,
  userName: userName,
  passWord: passWord,
  success: (res) => console.log('Joined meeting'),
  error: (err) => console.error('Join failed:', err)
};

if (userEmail) joinPayload.userEmail = userEmail;
if (tk) joinPayload.tk = tk;
if (zak) joinPayload.zak = zak;

ZoomMtg.join(joinPayload);
```

With those checks, an empty field never reaches the join call.